**When the user asks to see the diff on the page**

The lite report from `/claude-api hillclimb` in the claude-api skill has a summary table and per-case rows, so a user might ask for a round's diff displayed inline, a chart or a dashboard. Swapping out `report.html` for a custom version is the wrong response. The requested view goes into a separate page next to it, leaving the original in place. The rules for such pages are under the heading "Pages beyond `report.html`" in the report schema in `shared/evals/report/`.